A help desk lead's weekly report of promoted accounts keeps listing the same administrator, although other staff received the new roles. The report reads the wrong field from the Claude for Government Compliance API, the read-only feed of administrative audit events. The person who acts and the person an event is about can differ. On `user.role_changed`, the `actor` block names the administrator who made the change, while the top-level `user_id` and `user_email` name the user whose role changed.

```json
"type": "user.role_changed",
"actor": {
  "type": "user_actor",
  "user_id": "usr_00000000-0000-0000-0000-000000000001",
  "email_address": "tenant-admin@agency.example.com"
},
"user_id": "usr_00000000-0000-0000-0000-000000000002",
"user_email": "person@agency.example.com",
"old": "owner",
"new": "primary_owner"
```

Switching the report to `user_email` fixes the names, and `old` and `new` supply the role before and after.